Six workflows that an engineer invokes deliberately each have their own slash command. A standup update comes from `/standup`, a code review from `/review`, a structured debugging session from `/debug`, an architecture decision from `/architecture`, an incident response workflow from `/incident`, and a pre-deployment check from `/deploy-checklist`. Together they make up the command set of the engineering plugin, which Anthropic publishes in the `anthropics/knowledge-work-plugins` GitHub repository.